**Q: I'm writing my first MCP server and I keep seeing "resources" mentioned. What are they actually for?**

In a Model Context Protocol (MCP) server, resources are how you expose data to the clients that connect to it. If you have built a web backend before, the closest comparison is a GET request handler in a typical HTTP server: a client asks for something, and your code hands back the information.

That comparison also tells you when to reach for them. Resources fit situations where the client needs to fetch information rather than perform an action. A server that holds a set of documents, for example, could offer one resource that lists the documents and another that returns the contents of a single document.